Covering a whole deal process, from origination through execution, and not just the creation of materials, was the next step that Strib Walker described when Anthropic asked about his company's plans. Walker, Head of Product at the finance AI platform Rogo, anticipated longer and more complex workflows as the agent orchestrator Felix and the wider platform were extended. "Claude's strengths in long-context reasoning and artifact generation are a part of what makes that possible," he said. The versions in use at Rogo were Claude Opus 4.7 and Claude Sonnet 4.6.